# Test set size in Claude Code's `/eval-builder`

A *test set*, in the `/eval-builder` command of Claude Code, is a list of past pull requests that `/code-review` is run against. Some of them introduced a bug that was fixed later. The rest are *healthy*, meaning they have no known bug. The command is in public beta and works with a Claude subscription on Claude Code v2.1.346 or later, not with API keys.

The first set is small: Claude finds up to three pull requests that introduced a bug, plus similar healthy ones. That is below the size recommended for judging a rule in `REVIEW.md`, the file of review rules. Before testing a rule, ask Claude to add more pull requests. The target is at least 20 that introduced a bug and an equal number of healthy ones, because at that size the scores are steady enough to compare.

The number 20 has a second role. When the set reaches 20 bug-introducing pull requests, the eval reserves roughly a third of it as a final check. For that reserved portion you get total scores only. Those totals answer a question that the rest of the set can't: whether a rule also works on bugs it wasn't written for.

A test set also grows over time. Each time the team fixes another bug, run the command again:

```text
/eval-builder
```

Claude reuses the saved set, and you have it add the pull request that introduced the newly fixed bug. The set lives in `.claude/code-review/eval/`, and committing that folder shares it with the team. Building the set and running evals both count toward usage.